# Briefing: what to expect when an asset-comps map arrives

The asset-comps workflow, published in Anthropic's anthropics/life-sciences GitHub repository, delivers a competitive map for a drug under study, the subject asset.

**Delivery.** Claude is instructed to send the report path with a one-paragraph headline, or the file's exact text if the map itself was requested. It records `"complete": true` in `waypoints/progress.json` and preserves earlier `iteration_notes`. A request for changes returns `complete` to false until the edits are written.

**Contents.** Required parts are the bottom line, a single table of main rivals, standard-of-care baseline context, adjacent targets (different targets with the same clinical outcome), a projection of the landscape at expected launch, combination threats, withdrawn or failed programs with lessons, and gaps. If no withdrawn programs or gaps were found, the map states that. Each program has one full description, placed where it matters most, and is only named elsewhere with the point that heading adds.

**Where programs appear.** Competitors are graded Level 1 to Level 4. At Level 3 or 4, marketed drugs get a 1-2 sentence bullet and development programs get a Pipeline table row. Level 1 or 2 pipeline programs get that row plus a paragraph: 2-3 sentences late-stage, 1-2 early-stage, or a shared paragraph when they share a group row among the main rivals. Withdrawn programs at any level appear only in the Withdrawn/Failed table.

**Limits on claims.** Superiority is asserted only from a head-to-head trial. Results from separate trials are flagged as such, with differences like prior therapy or follow-up length named, and are not ranked. Unsourced findings are omitted or listed in Gaps as unverified. Launch timing is labelled an estimate with its basis, and only stated dates count as facts.